**Memo to engineering leads: go, go or test for Claude Sonnet 5.6**

This memo sorts Messages API services that currently run without thinking. Claude Sonnet 5.6 can't disable thinking, which takes time and uses output tokens. Each service therefore needs a migration verdict and a larger `max_tokens`. The increases assume `low` effort.

| Service type | Verdict | Add to `max_tokens` |
| --- | --- | --- |
| Coding, agents and documents | Move | About 16,000 |
| Classifiers | Move | About 1,024 |
| Chat and support | Test first | About 1,024 |

Chat and support get the cautious verdict because replies can start later.

Check each sum against 21,333. A service whose new limit is greater than that number must stream its responses, because the SDK requires it. A coding service at 8,192 today would reach about 24,192 and need streaming.

For a service in the first row that started at 4096 with thinking off and `"high"` effort, the migrated Python call is:

```python
client.messages.create(
    model="claude-sonnet-5-6",
    max_tokens=20000,
    thinking={"type": "adaptive"},
    output_config={"effort": "low"},
    messages=[{"role": "user", "content": "..."}],
)
```

The type `"adaptive"` lets the model determine when and how much to think.

Teams whose tests miss a speed target should follow a fixed sequence. They use `low` effort first. If that is too slow, they prompt the model to think less and accept that quality can fall, particularly where the task needs reasoning. Running Claude Sonnet 5.5 with thinking off is justified only after both attempts fall short.